Rotating an API key across a fleet of laptops is tedious, so systems administrator Dev Malhotra thought of having his settings server send Claude Desktop the next key inside its reply. He also wondered whether the key would show up when staff send diagnostics to the help desk.

In Claude Desktop's request-headers bootstrap mode, configured headers authenticate the fetch from the bootstrap server, the HTTPS endpoint returning configuration. The app reads `bootstrapHeaders` and `bootstrapHeadersHelper` only from device management or the local configuration file, never from the bootstrap response, so Dev's idea does not work. He can update the value in one of those two places, or point `bootstrapHeadersHelper` at a script that fetches a short-lived token from his secrets manager.

Header values are masked in the diagnostic report. Origin pinning applies in this mode exactly as it does in device-code mode.